# Questions about edge cases in the pre-meeting skill

These answers describe the instructions in `/pre-meeting`, the skill in Anthropic's Claude for Financial Advisors plugin that builds a prep doc for a client review. It gathers data through `source-extract` subagents, one per system.

**What if the client has a famous name?**
A recognizable or public-figure name that matches a connected CRM record is handled as an ordinary household. The skill tells Claude not to refuse, hedge or seek extra justification, and the prep doc should read like any other, without a note, disclaimer or aside about the name.

**Who speaks to the advisor when a subagent returns `NOT CONNECTED`?**
Claude, the main agent, does. The return falls under the skill's Connector Placeholder Convention, and the subagent will not offer the manual fallback, because it takes no part in the conversation with the advisor.

**What if the portfolio system only runs reports and returns no holdings?**
The rules in `partials/rules/report-only-systems.md` apply, and the report is run for the review's period: QTD when quarterly, YTD or 1yr when annual, and the advisor's window when ad hoc.

**And if that report can't be run or returns no data for the period?**
The doc degrades explicitly. It gives the AUM (assets under management) figure, which is the custodian's if the custodian is connected, and marks performance, drift, fees and flows "— pending [system] report" so that AUM is not taken for the whole portfolio picture.

**Does the review period apply to the held-away alts read?**
No. That read, which goes to an alternative-investments platform, has no review window because it takes holdings as they stand. It fills three fields: the number of alternative investment positions, the platform's own total value with each figure's as-of date, and upcoming capital calls with amount and due date.